**What am I agreeing to when Claude asks me to allow the eval runner command for the session?**

*It showed me a command before starting unattended `/claude-api hillclimb` rounds. I nearly clicked yes without reading.*

Read it first. Claude asks so that a permission prompt can't stall a round while nobody is watching, but the allowlist entry you create is the security boundary for the whole loop. Whatever that command executes runs under your standing approval.

Two habits keep the approval narrow. Limit the entry to the one exact runner command you were shown. Also pin the runner's dependencies with a lockfile and `npm ci`. The eval scaffold's harness-integrity gate, which hashes certain files to spot edits, only detects changes and is no substitute for a tight entry.